"Your first prompt" is the second of the four parts of Claude Code 101 on Claude Academy, and it holds two lessons. "Installing Claude Code" comes first. It is followed by a lesson named "Your first prompt", the same title as the part itself. This part sits between "What is Claude Code?" and "Daily workflows" in the course order.